Two test runs of a crossword-clue generator produce a puzzle of their own. The developer deliberately sends a wrong credential for a publisher who never approved paying for Claude usage, and the test expects one specific `403` code, but the other one arrives.

Linked billing (Claude Platform OAuth, beta, Claude API) has two codes whose causes can overlap: `user_profile_billing_not_authorized` and `user_profile_not_billable`. A request that fits causes of both can receive either one, and a wrong credential for an unlinked customer is exactly such a request.

The test should accept both codes, and the production handler should send both down one path. The same holds when diagnosing by hand: if the causes listed for the code you received don't explain the refusal, go through the other code's causes too.